**A naming trap: no `create` for session resources**

Agents, environments, sessions and vaults in Claude Managed Agents (beta) all start with `create`, or `New` in Go, so guessing the same verb for a session's resources is an easy mistake. Most of that resource's methods are conventional: `retrieve`, `update`, `list` and `delete` in Python and TypeScript, and `Get`, `Update`, `List` and `Delete` in Go. The first one breaks the pattern. It is `client.beta.sessions.resources.add` in Python and TypeScript, and `Sessions.Resources.Add` in Go.